Before launch, the developer of a grant-writing assistant needs a sample record for the pager rule that fires when the server blocks a destructive shell command. She has been guessing at field names.

Claude Managed Agents (beta) reports such a block on the session's event stream. When the `bash` tool is under the `auto` permission policy, the server evaluates each call before it runs. A call that it judges high-risk and denies shows up as an `agent.tool_use` event like this one:

```json
{
  "type": "agent.tool_use",
  "id": "sevt_01pqr...",
  "name": "bash",
  "input": {
    "command": "rm -rf /workspace/reports"
  },
  "evaluated_permission": "deny",
  "evaluation": {
    "type": "auto",
    "evaluated_permission": {
      "type": "deny",
      "reason_code": "high_risk"
    }
  },
  "processed_at": "2026-03-25T14:05:12Z"
}
```

The top-level `evaluated_permission` is the string `"deny"`, while the one inside `evaluation` is an object. Her rule should match `evaluation.type` equal to `"auto"` and the nested `reason_code` equal to `"high_risk"`, then attach `input.command` to the page.